The Claude API's beta Add a Telemetry Destination Workspace endpoint places a workspace on a telemetry destination's workspace list, with a restriction on archived workspaces. If a workspace is archived and is not on the destination's list yet, the endpoint can't add it. The restriction is stated for archived workspaces that are absent from the list; adding a workspace that is already listed changes nothing and returns its existing entry.